Looking up a user's identity in the Drata platform is the job named by the one lookup tool in the Drata plugin for Claude, `Drata_lookupUserIdentity`. Getting the company, evidence or a vendor falls to a different group of three tools on the plugin's Claude marketplace listing, which are `Drata_getCompany`, `Drata_getEvidence` and `Drata_getVendor` respectively.